**Q: How do I block one website from Web Fetch in Claude Desktop without removing the whole tool?**

In Claude Desktop on third-party (3P), add single-site entries to `disabledBuiltinTools`:

```json
["WebFetch(domain:example.com)", "WebFetch(domain:*.example.com)"]
```

You need both, because the first entry doesn't cover subdomains such as `www.example.com`. The entries stop Web Fetch from opening the site in Code sessions. In Claude Desktop 20.24353.0 or later, they also apply to Web Fetch in the Claude tab.

The scope is limited to Web Fetch. A single-site entry doesn't apply to Web Search, and it doesn't apply to the shell commands of a task.